**Q: Getting "Command path can't be followed" on a hook with a `python3 -c` one-liner. Claude plugin directory submission. Fix?**

Move the code into a file in the plugin and run that file by its full path. In the command of a hook or an MCP server, the directory requires every path to be written out in full from `${CLAUDE_PLUGIN_ROOT}`, the variable that Claude Code sets to the plugin's installation directory:

```bash
python3 ${CLAUDE_PLUGIN_ROOT}/check.py
```

Four things in such a command block validation with **Command path can’t be followed**:

- Any variable other than `${CLAUDE_PLUGIN_ROOT}`
- A command substitution
- A wildcard
- An inline program such as `python3 -c`

Because the finding is blocking, fix it before you submit from the developer portal.